Working with Brightcove video content in plain language, by asking Claude, depends on a link between Claude and the Brightcove account that holds the content. That link is supplied by the Brightcove MCP server, which the Claude marketplace lists under the plugin name Brightcove. As the listing puts it, the server "connects Claude to your Brightcove account so you can work with your video content in plain language."